Hannah maintains an archiving job, and her shortcut for fetching every revision of an Artifact was a loop that counted 1, 2, 3 and dropped each number into the URL. She assumed revisions were numbered in order.

That assumption does not fit the Compliance API's Download Code Artifact Version Content endpoint, `GET /v1/compliance/apps/code/artifacts/{artifact_id}/versions/{version_id}`. Its `version_id` path parameter is an opaque string, meaning an identifier to be passed along as received rather than constructed or interpreted. The values come from the Artifact's `versions` list, so her job should read that list and copy each identifier into the path unchanged.

An identifier saved earlier can also go stale. Older versions are dropped as new ones are published, and a request for one that is no longer kept returns `404`. In that case Hannah's job should list the Artifact's versions again.